**Worked example: two founders and the full Claude Startups cohort**

Consider two hypothetical founders dealing with Claude Startups, Anthropic's program for early-stage founders building on Claude, at the point when its program page reports the current cohort as full.

**The first founder applied and was still in review.** Her application did not move forward, because Anthropic had no space for more members once the cohort filled. Anthropic says it emailed everyone affected, and it encourages such applicants to apply when applications open for the next cohort. She cannot reapply immediately, since new applications are not being accepted for now; Anthropic attributes this to interest far higher than it expected. Her next step is to subscribe to the Claude Startup newsletter, which announces when the next cohort's applications open and also delivers founder stories, playbooks, and product news.

**The second founder is already a member.** He can access discounts and credits worth up to $45,000 from companies building with Claude. Suppose he also has a technical question for Anthropic. He can bring it to an Applied AI session, a live group webinar for members held every other week. Each session covers a topic and includes an AMA, a question-and-answer segment with Anthropic's Applied AI team. To attend, he registers with a link that members get by email and in the Claude Startups portal.